The team behind a language-learning app keeps its tutoring agent's configuration in a one-off Ruby script that someone runs by hand. Nobody can say who changed the instructions last month or what they were before.

Claude Managed Agents has a recommended answer: define agents and environments as version-controlled files, and sync them with `ant apply`, a command of the `ant` CLI. An agent carries the model, system prompt and tools, and an environment carries settings such as its type and networking. Once both live as files in the repository, their changes appear in the team's version history like any other edit, and `ant apply` brings the platform in line with them.

Creating these objects in code, with `client.beta.agents.create` and `client.beta.environments.create` in the Anthropic Ruby SDK, remains available. That route is for cases where they must be provisioned programmatically, and in production the create call belongs in setup.